**A `userConfig` manifest with `api_url` and `api_token`**

This `.claude-plugin/plugin.json` file shows how a Claude Code plugin uses `userConfig` to ask for two values. `api_url` is a required string labeled "API URL". `api_token` is also a required string, and it adds `"sensitive": true`, which masks the input in the configuration dialog and sends the value to Claude Code's credential store.

```json
{
  "name": "my-plugin",
  "userConfig": {
    "api_url": {
      "type": "string",
      "title": "API URL",
      "required": true,
      "description": "Base URL of your team's API"
    },
    "api_token": {
      "type": "string",
      "title": "API token",
      "required": true,
      "description": "Token for your team's API",
      "sensitive": true
    }
  }
}
```